Marco has built a remote connector for his recipe-planning site and wants people to register using the Claude account they already have. Before he writes any code, he needs to know whether he qualifies and where the setup happens.

The feature he wants is the Claude sign-in option for connectors, which is in beta. It is meant for developers whose remote connector has a Verified listing in the Connectors Directory. If Marco's connector isn't listed yet, submitting it to the directory comes first, and Anthropic decides which listings are Verified.

Once the listing is published and Verified, Marco sets up the sign-in option with an OAuth app that he creates in the Claude Console. His server authenticates as that app with a client secret or a signed JWT.